Nadia has two agent sessions that pass notes to each other while preparing a product launch, one handling copy and the other handling schedules. She wants her monitor to show these notes like a chat, with the sender on the left and the text on the right, without writing a parser to pull the two apart.

The Claude Agent SDK for TypeScript supplies both parts separately. Version 0.3.205 added structured `name` and `body` fields to peer-message session events, the events for messages that come from a peer session. `name` exposes the sender's display name, and `body` holds the decoded message body. On 0.3.205 or later, Nadia's monitor can put `name` in the sender column and `body` in the text column.